**Silencing Claude Code phone notifications while I'm at my desk**

*I love getting pushes on my phone when I step away, but it's silly when my phone buzzes while I'm sitting right at the computer. Can Claude Code tell that I'm here?*

You can tell it with a marker file. Claude Code 2.1.181 (June 17, 2026) added the `CLAUDE_CLIENT_PRESENCE_FILE` environment variable for this purpose. Point the variable at a marker file, and mobile push notifications are suppressed while you're at the machine:

```bash
export CLAUDE_CLIENT_PRESENCE_FILE=/path/to/marker-file
```

The path above is a placeholder for your own file. The variable requires version 2.1.181 or later.